Internal codenames, go-links, internal URLs, Slack links and employee-only docs have to stay out of anything added to the Claude Code playground that Anthropic DevRel maintains. Secrets, internal email addresses, customer data and internal metrics are barred as well. The two groups form the second and third checkboxes of the pre-flight checklist in the pull request template of anthropics/claude-code-playground, which names `_template/PREFLIGHT.md` as the place for the full checklist.